**Continuing a conversation without restarting anything**

Claude has replied to the first message of a session on your Claude Code self-hosted environment (Team and Enterprise plans, public beta), and you want to add another instruction. Nothing on the host needs restarting first. Finishing a turn does not detach the session, so the follow-up can go out immediately. What makes this possible is the runner, the process executing the session on your infrastructure, which is still running when the first turn ends.